A GitHub Actions workflow for a fitness-tracking app saves the runner's identity token to a file once, then runs two scripts that manage the Anthropic organization. The first script authenticates, and the second one can't with the same file.

The workflow uses workload identity federation, where the SDK or `ant` CLI exchanges a JWT for an access token to call the Admin API. By default, a JWT with a `jti` claim is accepted only once, and GitHub Actions tokens have that claim. The first script's exchange used up the token.

The workflow must write a fresh JWT to the file named in `ANTHROPIC_IDENTITY_TOKEN_FILE` before each new process starts. The same applies to each refresh: a long-running script refreshes its access token before expiry, and a fresh JWT has to be in the file by then. For several `ant` commands, a federation profile is the better fit because it saves the access token between them.